**`processed_at` on a `user.interrupt` event**

`processed_at` is the timestamp that Claude Managed Agents (beta) sets when an event finishes processing. On a `user.interrupt`, it stays `null` (`None` in Python) until the agent applies the interrupt, and the session stays `running` during that time. The call that sends the interrupt returns as soon as the events are queued. A model response in progress stops immediately, although applying the interrupt can take longer while tool calls are running.